`client.Beta.Organization.Connectors` is a beta resource in the Anthropic Go SDK with two read-only methods. `Get` takes a `connectorID` string, calls GET /v1/organizations/connectors/{connector_id} and returns `*anthropic.BetaConnector`. `List` needs no ID, calls GET /v1/organizations/connectors and returns `*pagination.PageCursor[anthropic.BetaConnector]`. In the example, `client` is the SDK client and `ctx` is a `context.Context`:

```go
var getParams anthropic.BetaOrganizationConnectorGetParams
connector, err := client.Beta.Organization.Connectors.Get(ctx, connectorID, getParams)

var listParams anthropic.BetaOrganizationConnectorListParams
page, err := client.Beta.Organization.Connectors.List(ctx, listParams)
```